**Read and change tags on one project**

*Anthropic Python SDK: get a project's tags, then change them. Which methods?*

Use the beta resource `client.beta.organization.apps.projects.tags`, which identifies the project by `claude_project_id`.

```python
tags = client.beta.organization.apps.projects.tags.retrieve(claude_project_id)
tags = client.beta.organization.apps.projects.tags.update(claude_project_id, **params)
```

Reading goes through `retrieve`, a GET request to /v1/organizations/apps/projects/{claude_project_id}/tags that needs only the project ID. Changing goes through `update`, which sends POST to the identical path and takes keyword parameters after the ID. Each of the two methods returns a `BetaProjectTags` object, so the same type comes back whether you read the tags or write them. The tag keys themselves are a separate resource, found at `client.beta.organization.apps.project_tag_keys`.